Most Claude Code users never have to add Anthropic's official plugin catalog by hand. The first time you start an interactive terminal session, Claude Code adds the `claude-plugins-official` marketplace for you. Two things can stop this from happening: a managed policy that blocks it, or the variable named `CLAUDE_CODE_DISABLE_OFFICIAL_MARKETPLACE_AUTOINSTALL`.